A volunteer who patches a Model Context Protocol (MCP) SDK on weekends wonders whether much of that code could be produced automatically from the spec, and whether a model should write some of it.

The MCP roadmap of 2026-11-16 sets out to test that idea in "the generated-artifacts experiment." The SDK Working Group would generate a candidate Tier 1 SDK and its companion quickstart examples from the specification, then validate both against the conformance test suite.

The output is a report: published findings plus a recommendation for the next cycle. That recommendation would include which layers should use deterministic code generation and which should be model-assisted. The generated SDK is a candidate in an experiment, and the roadmap reflects current thinking that may shift or be deferred, so the volunteer should watch for the findings before changing how she contributes.